Kwame leads a team at a logistics firm and plans one Claude Code package that bundles shortcuts, specialist helpers, automatic checks and a link to an outside service. He needs to know where each piece belongs.

His plan matches the full-featured plugin pattern in the plugin-structure skill, part of the plugin-dev plugin in Anthropic's claude-plugins-official repository. That pattern is a complete plugin with all component types. The manifest sits at `.claude-plugin/plugin.json`. At the plugin root, `commands/` holds user-facing commands, `agents/` holds specialized subagents, and `skills/` holds auto-activating skills. Event handlers go in `hooks/`, which contains `hooks.json` and its own `scripts/` folder. External integrations are defined in `.mcp.json`, the file for MCP server definitions. A separate top-level `scripts/` directory keeps shared utilities.

Kwame should place these component directories at the root and never nest them inside `.claude-plugin/`.